The Harness MCP Server is a plugin listed in the Claude plugin marketplace. According to its listing, it connects AI agents to Harness across six areas: CI/CD, code repositories, pull requests, services, environments, and feature flags. The listing includes an "Add to Claude" link for adding the plugin to Claude.